Checking that an exported Claude Enterprise artifact is intact starts with pulling the `content` value out of the JSON that the Compliance API's artifact content endpoint returns. Encode that text as UTF-8, then count its bytes and compute its MD5. The surrounding response body is not part of the measurement. The results should be compared with `size_bytes` and `md5` for the same `version_id`, as reported by Get artifact metadata.